**What does the agent actually see when it tries to open a page outside its domain list? (Claude Managed Agents)**

With `web_fetch`, the agent receives an error result for that call. In the session's events, the matching `agent.tool_result` event has `is_error: true`, and its content names the error code `url_not_allowed`. For example, take this Python config entry:

```python
{"name": "web_fetch", "blocked_domains": ["ads.example.com"]}
```

A fetch of a URL on `ads.example.com` yields that error result.

`web_search` behaves differently. When its `allowed_domains` or `blocked_domains` list excludes a site, results from that site are simply omitted from what the search returns. So look for `url_not_allowed` when debugging a refused fetch, and check the search tool's own list when expected search results are missing.